Ravi's two-person startup keeps its coding conventions in a `CLAUDE.md` file. He is setting up a helper to write code and wants it to respect those conventions, handle failures and name things clearly.

The generation agent template in `system-prompt-design.md`, part of Anthropic's plugin-dev toolkit for Claude Code plugins, already includes these requirements. A generation agent is one that creates code, tests or documentation, and its template reads:

```markdown
**Quality Standards:**
- Follows project conventions (check CLAUDE.md)
- [Specific quality metric 1]
- [Specific quality metric 2]
- Includes error handling
- Well-documented and clear

**Output Format:**
Create [what] with:
- [Structure requirement 1]
- [Structure requirement 2]
- Clear, descriptive naming
- Comprehensive coverage
```

The first standard directs the agent to check `CLAUDE.md` for project conventions. Error handling, clear documentation, descriptive naming and comprehensive coverage are fixed lines. Ravi adds his own metrics and structure requirements in the bracketed slots.